The IP allowlist endpoints (in beta) and the Usage and Cost Analytics API are common ground for the two Claude organization types. Claude Console (Claude Platform) and Claude Enterprise (claude.ai) organizations can both call the Admin API's IP allowlist endpoints, and both can obtain usage and cost reports from the Usage and Cost Analytics API. Enterprise organizations have a second reporting option, the Claude Enterprise Analytics API.